**Testing and Workflow templates (claude-md-improver)**

Testing and Workflow are two of the CLAUDE.md sections that the claude-md-improver skill, from Anthropic's claude-md-management plugin, provides templates for. Testing documents the testing approach: it lists test commands alongside what each one tests, plus testing conventions or patterns. Workflow documents development workflow patterns, such as when to do something and the preferred approach for a given task.

```markdown
## Testing

- `<test command>` - <what it tests>
- <testing convention or pattern>
```

```markdown
## Workflow

- <when to do X>
- <preferred approach for Y>
```